**How to check a change locally in the Claude Agent SDK for Python**

The GitHub repository anthropics/claude-agent-sdk-python has a project file, CLAUDE.md, that lists the commands for linting, type checking and testing, together with a map of the code.

**1. Find the file to edit.** The main package is `src/claude_agent_sdk/`. A change to interactive sessions belongs near `client.py`, which holds ClaudeSDKClient. The one-shot query function lives in `query.py`, and the type definitions are in `types.py`. Internal implementation details sit under `_internal/`: `transport/subprocess_cli.py` manages the CLI subprocess, and `message_parser.py` contains the message parsing logic.

**2. Lint and format.** The first command checks for issues and fixes them automatically, and the second formats the code. Both cover three directories.

```bash
python -m ruff check src/ tests/ scripts/ --fix
python -m ruff format src/ tests/ scripts/
```

**3. Typecheck.** The mypy command covers `src/` and `scripts/`. Unlike the two ruff commands, it does not name `tests/`.

```bash
python -m mypy src/ scripts/
```

**4. Run the tests.** Passing the directory to pytest runs every test, while passing a file path runs only that file.

```bash
# Run all tests
python -m pytest tests/

# Run specific test file
python -m pytest tests/test_client.py
```